**What do the "after 1m with no new words" and "10m limit" messages mean when voice dictation quits in Claude Code?**

Both are footer messages that Claude Code shows when a tap-mode voice recording ends on a time limit.

`dictation stopped after 1m with no new words` appears when 60 seconds went by without any words being recognized. If you were silent, that explains it. If you were in fact talking during that minute, try the troubleshooting fixes for the `No speech detected` error.

`dictation stopped at its 10m limit` appears when the recording has run for 10 minutes, which is the maximum total length of a tap-mode recording.

In either case, the words already transcribed stay in the prompt unsent, and pressing `Enter` sends them.